Watching the primary stream of a multiagent Claude Managed Agents (beta) session also reveals child-thread transitions, since those are cross-posted there. A thread that starts executing yields `session.thread_status_running`, an event that all sessions, multiagent or not, emit for their primary thread. Automatic retry after a transient error yields `session.thread_status_rescheduled`. Once a turn is complete and the thread is waiting for input, the event is `session.thread_status_idle`, which carries `stop_reason`.